Mei, who administers Slack for a small publishing house, sent `@Claude connect` and got the code she wanted. Underneath it, though, a footnote said the install "is out of date". She wonders whether this needs a different fix from the error that blocks the code entirely.

It doesn't. Claude Tag sometimes issues a pairing code, the code used to link the workspace to a Claude organization, while still flagging the outdated installation in a footnote. The ordinary reinstall clears it. As a Slack workspace admin, Mei opens Claude for Slack (`claude.com/claude-for-slack`), clicks **Add to Slack** without uninstalling the existing app, and approves Slack's consent screen, which lists each permission being added. The reinstall goes over the current app, so her settings carry over.